Ten minutes for one `wait` call and thirty minutes after Claude ends its turn are the limits that Anthropic's Python tutorial picked for its async tool loop on the Claude Messages API. They are the program's own settings. When adapting the loop, measure the slowest background tool and set the end-of-turn limit above that duration, since the loop ends if no call finishes in time. The first limit is `MAX_WAIT_SECONDS` (600), and the one to size against the slowest tool is `MAX_IDLE_SECONDS` (1800).